**Q: Argo CD didn't complain when I previewed pointing our old MCP tunnel app at chart 3. The tunnel has the "This is a beta tunnel" banner. Safe to sync?**

No, don't sync it. The absence of a complaint means nothing, because with Argo CD or `helm template` nothing stops chart 3 from replacing the old install. Never change that install's chart.

A Claude Enterprise tunnel with the banner "This is a beta tunnel" runs Helm chart 2 (or earlier) or the research preview's Docker Compose file, and it has no in-place upgrade. The route forward is replacement: set up a new tunnel next to the old install and move members over to it. Keep the old tunnel working, on its existing chart, until the replacement is done.